**How to write the check-in that ends Step 1: Baseline (single agent loop kit)**

The single agent loop kit, published at anthropics/single-agent-loop-kit, helps fold the subagents of a multi-agent system into one agent loop and scores each change on the same eval before and after. Once the unchanged system has been run as variant `baseline`, Claude writes a check-in for the person. These steps produce it.

1. **Use the set layout.** The format comes from the skill's `SKILL.md` and has three parts, Found, Recommend and Need.
2. **Report the numbers under Found.** Include the score, latency, and model calls and tokens per task. Show how many tokens the run used next to the estimate that was given for it.
3. **Explain the failures.** List each failing task with its cause from the trace, kept to one line.
4. **Show the coverage gaps.** For every chain (a set of agents that run together in production) and every type of break the eval misses, give the task that would be added. Order the list so that the ones touched by the next change come first.
5. **Estimate the runs ahead under Recommend.** Give a token estimate for each eval run that the first change needs, so that a single answer from the person approves the change and those runs together. After the baseline, estimates are made from the baseline itself, which covers every task:

```bash
python3 <skill folder>/scripts/estimate.py <flow dir> baseline --reps <r>
```

6. **Finish with Need.** This part holds one question for the person.